`client.Beta.Agents.New()` is one of the create methods that the Anthropic Go SDK retries under a narrower rule than most of its methods. The SDK repeats such a call in only two cases: the Claude API answered with 429 Too Many Requests, or the SDK couldn't connect and therefore never sent the request. The API hasn't processed the request in either case, which means a second attempt can't create a second resource. The restriction exists to avoid duplicate resources, and it applies to some create methods, not to all of them.